**Declaring a cloud provider's whole range as a shortcut**

Jonah, a DevOps contractor, hosts a client's Claude Code sign-in server on a cloud VM with a public IP. To get `/login` to accept it, he considers declaring the cloud provider's published address range as the client's internal network.

He should not. The `gatewayInternalNetworks` managed setting (Claude Code v2.1.268 or later) lets `/login` accept a Claude apps gateway inside a listed public IPv4 block when the developer's machine connects from that same block. A declared block narrows who can sign in, but it doesn't prove where a machine is. A block shared with other tenants, such as a cloud provider's public range, lets anyone in it pass the same check.

Only address space the organization controls belongs in the list. Jonah instead gives the gateway a private address, which `/login` accepts without the key.